After adding one sentence to her system prompt, the developer of a pet boarding site saw multi-pet discount quotes improve, though less than she had hoped. Her app runs Claude Sonnet 5.5 at `medium` effort with adaptive thinking and structured outputs, which return JSON matching her schema. The sentence sits at the end of the prompt:

```text
Think the problem through before you answer.
```

How much it helps depends on effort, the setting that controls how much Claude Sonnet 5.5 thinks. At `low` and `medium`, the line raises accuracy, though not to what the model reaches at `high`, and the increase in output tokens is larger. At `high`, the line brings accuracy close to `xhigh` for a modest increase in output tokens. For quotes near `xhigh` accuracy, she keeps the line and raises effort to `high`.